Six deliverables make up a finished email sequence: an overview table, the full email drafts, a flow diagram in text, branching logic notes, A/B test suggestions and a list of metrics to track. The table records each email's number, subject line, purpose, timing, primary call to action and condition. The diagram shows branches and exit points, and the notes summarize every condition, exit and suppression. This is the output format that the email-sequence skill of Anthropic's Marketing plugin sets for Claude.